Before approving a small internal project, an HR operations lead named Dana wants to see what Claude actually produces when a staff question spans two tables, with department names in one and salaries in the other.

The Claude Cookbook guide "Text to SQL with Claude" (September 23, 2024), whose code sets the model to `claude-sonnet-5-5`, shows such a case. Its SQLite test database has `employees` and `departments` tables. The prompt held the schema, three example question/SQL pairs (a technique called few-shot learning), and the question "What are the names and salaries of employees in the Marketing department?" Claude generated:

```sql
SELECT e.name, e.salary
FROM employees e
JOIN departments d ON e.department_id = d.id
WHERE d.name = 'Marketing';
```

The query joins the tables on the department ID and filters by department name. Run against the test database, it returned 20 rows of names and salaries.